**A permanent link to a connector's description and screenshots**

Opening the address below on claude.ai shows Dovetail's entry in Anthropic's directory, including its description and screenshots:

```text
https://claude.ai/directory/connectors/dovetail
```

The last segment, `dovetail`, is the slug. Each developer gets theirs upon approval of their submission, and it is fixed from then on. Once a connector is published, `https://claude.ai/directory/connectors/SLUG` with its own slug filled in is permanent. This address is the directory connector's listing URL.